Seeing **Contact sales** on the Claude Console's **Rate limits** page, or an error when submitting a limit increase, is expected for certain organizations on Claude Models on Google Cloud (Anthropic managed). It happens with customer-managed encryption keys (CMEK) turned on, with HIPAA readiness enabled, or under a zero data retention (ZDR) arrangement. These organizations go through sales or their Anthropic account representative, channels that remain open to all other organizations as well, because they can't use the **Request higher limits** form.